# Arithmetic exercise: 950 tokens or 1,030 on Claude Opus 4.8?

A script writes alt text for a catalog by sending the same 950-token instructions to the Claude API 20 times within a few minutes. Prompt caching could reuse that prefix, but Claude Opus 4.8 needs 1,024 tokens, the same minimum as Claude Opus 4.1, Claude Sonnet 5 and Claude Sonnet 4.6. Should the developer add 80 tokens of examples?

Let one unit be the price of one base input token, and count only the shared prefix.

**Short version.** Uncached content is billed as regular input: 20 × 950 = 19,000 units.

**Long version.** A write with the 5-minute TTL costs 25 percent more than base input: 1,030 × 1.25 = 1,287.5 units. The other 19 requests read 19 × 1,030 = 19,570 tokens at the model's read price, *r* units per token. The total is 1,287.5 + 19,570*r*.

**Comparison.** The long version wins when *r* is below about 0.9. The read price differs by model, but reads cost much less than uncached input, so the longer prompt can be the cheaper one. The `cache_control` breakpoints add nothing to either total, however many are used, because they only determine which sections cache independently.

**Two conditions.**

- The 19 reads assume ordering. An entry becomes available only after the first response starts, so the script must wait for that response before sending the others in parallel.
- The advice suits prompts that are slightly short. The gap from 950 is wider on Claude Opus 4.7 and Claude Mythos Preview (2,048 tokens) and widest on Claude Opus 4.6, Claude Opus 4.5 and Claude Haiku 4.5 (4,096 tokens).